**How do I set a retention period for a Claude Enterprise organization?**

*Q: Just became an Owner on our Claude Enterprise plan. What are the steps to limit how long chats and projects are kept?*

A: Setting a custom data retention period takes three steps:

1. Log in to your Owner account on the Claude Enterprise plan.
2. Set the retention period you want, which must be at least 30 days.
3. Save your changes.

Pause before step 3. Saving immediately deletes any data that falls outside the new period, and it cannot be recovered. If nobody has set a period before, data has been retained indefinitely, so the first save may remove a long history of chats and projects. Months count as 30 days each.